An analyst covering an apparel chain wants to know whether its shop revenue is rising because it opened more locations or because each location sells more. The revenue-by-channel template in the initiating-coverage skill has rows for both. The skill is in the equity-research plugin of Anthropic's financial-services GitHub repository, and the template sits in Step 2 of Task 2, Financial Modeling. It is used only if applicable to the company. The rows are:

```
Direct Sales
E-commerce/Online
Wholesale/Partner
Retail Stores
  Company-owned stores
  Store count
  Sales per store
Other Channels

TOTAL REVENUE
```

Revenue splits into five channels: direct sales, e-commerce/online, wholesale/partner, retail stores and other channels. Retail is the only one with sub-rows. It shows company-owned store revenue, store count and sales per store, so the analyst can read the latter two across the years.